**Telling the agent where to look and who to point to**

Before an "Ask the Company" agent in Claude Cowork searches other systems, it checks a set of reference files that act as its routing table. A service catalog and team directory tell Claude where to look and who to point to, and a glossary and a "where to find things" onboarding doc belong with them. Collect these in a single folder and grant Claude access through the Claude desktop app. That folder is the agent's working folder.